**Q: Can a known bypass sit in our backlog until next quarter while we keep calling our Claude offering non-promptable?**

No. Non-promptable status on Claude Platform rests on limits that your product enforces, and gaps in a limit need to be fixed. When a gap can't be fixed promptly, you treat the offering as promptable.

That leaves two options for a bypass you already know about. You can move the fix up and close the gap promptly, or you can handle the product as a promptable offering and meet what that classification requires. Anthropic's page "Requirements for promptable and non-promptable offerings" lists those requirements. If the fix changes the model, the prompt, or a feature, try to break the limit again and record the results.